A blanket search-and-replace is the wrong tool for moving Claude structured-output calls from `anthropic` Python SDK 0.x to 1.x, because only some of them change. Read what follows the equals sign. Curly braces, as in `{"type": "json_schema", ...}`, mark a raw schema that now lives at `output_config={"format": {...}}`. A bare class name, such as a Pydantic model handed to `stream()` or `tool_runner()`, is still correct as `output_format` and gets no edit.

```python
client.messages.stream(..., output_format=Forecast)  # keep

client.messages.stream(..., output_format={"type": "json_schema", "schema": schema})  # rewrite as below
client.messages.stream(..., output_config={"format": {"type": "json_schema", "schema": schema}})
```